**When `last_miss_cause` is `null` in Claude Code**

`prompt_cache.last_miss_cause`, the object in Claude Code's status line JSON that names the likely cause of the latest prompt cache miss, has the value `null` in two situations. It is `null` until the session's first miss occurs. It becomes `null` again whenever Claude Code couldn't identify a cause for the most recent miss. A status line script should handle both cases with a fallback such as jq's `// empty`. The object requires Claude Code v2.1.260 or later.

```bash
CAUSE=$(echo "$input" | jq -r '.prompt_cache.last_miss_cause // empty')
```